After scoring his hardware store's advice bot, Luis noticed one weak reply from Claude. He added a sentence to the instructions, retried that one question, liked the result, and was about to ship the change.

Step 5 of the prompt evaluation workflow in the Claude Academy course on Claude with Amazon Bedrock calls for a fuller check. Once a baseline score exists, you change the prompt, for example by adding more specific instructions, and then run the revised prompt through the entire evaluation pipeline again. The course's revised Python template adds a final line:

```python
prompt = f"""
Please answer the user's question:

{question}

Answer the question with ample detail
"""
```

For Luis, rerunning means merging every test question into the new prompt, sending each to Claude, having the grader score all the responses, and averaging them. He compares that average with his baseline to see which version performs better.